Rafael manages marketing for a chain of bicycle repair shops. He wants live search data in Claude, but he has noticed that the tool offering it can also reach advertising accounts. His question is whether something could be altered in the shops' ads without his say.

The tool is the PaidSync connector, which comes bundled with Google Search Console by PaidSync.ai, a plugin in the Claude marketplace. The connector is what lets the plugin work live instead of from Search Console exports, and it does also manage ad accounts.

The plugin's listing addresses Rafael's concern directly. It states that any change the connector makes "is shown to you first and made only after you approve it." By that description the order is fixed: the change is shown to Rafael, he approves it, and only then is it made. A change that he has not approved is not made.